**`stop_reason: "tool_use"`**

`stop_reason: "tool_use"` is the value a Claude API response carries when Claude wants to call a tool, which is a function you defined and your code runs. The same response includes a content block of type `tool_use` that names the tool and supplies the input Claude wants to call it with. Treat this stop reason as the signal to execute the function. In TypeScript:

```typescript
if (response.stop_reason === "tool_use") {
  const calls = response.content.filter((block) => block.type === "tool_use");
  // each call has block.id, block.name and block.input
}
```